**My C# code assumes every tool call event has an `Evaluation`, and a reviewer flagged it. Isn't it always there?**

Your reviewer is right. In Claude Managed Agents (beta), two events show how a call was evaluated: `agent.tool_use` for prebuilt tools such as bash and file operations, and `agent.mcp_tool_use` for MCP server tools. Both carry `evaluated_permission`, which C# and Go name `EvaluatedPermission` and Java and PHP name `evaluatedPermission`. The `evaluation` field (`Evaluation` in C# and Go) is usually present but not always, so handle the case where it's missing.

Don't look for the tool's output on these events either. It arrives separately, in `agent.tool_result` for a prebuilt tool and in `agent.mcp_tool_result` for an MCP tool.